**`agent.message` is not emitted for every piece of agent text**

`agent.message` is the event from which a Claude Managed Agents client reads the agent's text. In a session with async tools, text can lack this event when the same response also starts a script or waits for one. While scripts are open, a message that asks for a report makes one more likely, though it is no guarantee. In the Python SDK:

```python
client.beta.sessions.events.send(session.id, events=[{
    "type": "user.message",
    "content": [{"type": "text", "text": "Report your progress so far."}],
}])
```